**Tools in the Dropbox connector for Claude**

The Dropbox connector for Claude connects a user's Dropbox files directly to Claude and provides 19 tools. In the alphabetical order of its Claude marketplace listing, they are:

- `check_job_status`
- `copy`
- `create_file`
- `create_file_request`
- `create_folder`
- `create_shared_link`
- `delete`
- `download_link`
- `fetch`
- `file_preview`
- `get_file_metadata`
- `get_file_request`
- `get_shared_link_metadata`
- `list_file_requests`
- `list_folder`
- `list_shared_links`
- `move`
- `search`
- `who_am_i`

The list begins with `check_job_status` and ends with `who_am_i`.